A platform engineer named Tomasz has Claude Code configured to use Amazon Bedrock. A colleague talks to Claude Code all day, but Tomasz cannot get speech input going and suspects his headset.

His authentication is the obstacle. Voice dictation in Claude Code, the feature that turns speech into prompt text, does not process audio locally. It streams the recorded audio to Anthropic's servers for transcription, and that speech-to-text service is available only when the user authenticates with a Claude.ai account. It is not available when Claude Code is configured to use an Anthropic API key directly, Amazon Bedrock, Google Cloud's Agent Platform, or Microsoft Foundry.

To speak his prompts, Tomasz needs to authenticate Claude Code with a Claude.ai account instead of Bedrock and then run `/voice`. He also needs a local microphone.